An IT consultant is writing a handover note for a client who scans its network with Rapid7 InsightVM. The client's staff will be analyzing vulnerability data through Claude, and the consultant wants the note to record, by exact name, every action that the add-on offers.

The add-on is Rapid7 Bulk Export, a plugin in the Claude marketplace that fetches data from the Rapid7 Bulk Export API, loads it into a local DuckDB database and exposes SQL query tools. It provides eight tools:

```
start_rapid7_export
check_rapid7_export_status
download_rapid7_export
load_rapid7_parquet
query_rapid7
get_rapid7_schema
get_rapid7_stats
list_rapid7_exports
```

Four of the names refer to exports: `start_rapid7_export`, `check_rapid7_export_status`, `download_rapid7_export` and `list_rapid7_exports`. The other four are `load_rapid7_parquet`, `query_rapid7`, `get_rapid7_schema` and `get_rapid7_stats`. Every name contains `rapid7`, and the consultant copies all eight into the note as written.